**Revoke** and **Archive** are separate actions on a Claude Enterprise MCP tunnel's page, since archiving does not revoke tokens. An Owner or Primary Owner opens the page from **Organization settings > Tunnels** (https://claude.ai/admin-settings/tunnels). For every token under **Connect tokens** and **Setup tokens**, the Owner picks **Revoke** in its three-dot menu. Afterward comes **Archive**, in the three-dot menu at the top of the page. Archiving is permanent and disconnects the tunnel's clusters and hosts.